Our custodian and portfolio platform hold some of the same data, and the portfolio platform also handles alternatives. What gets read, and when?

Nothing from the overlapping data is read until you answer the book-of-record question, which asks which system is authoritative. The `/pre-meeting` skill in Anthropic's Claude for Financial Advisors plugin applies that ban to either system's read, whether dispatched to a subagent or done inline. If you name the custodian and your portfolio system (source 2) is also an alts platform, three reads go out: the custodian's shared-group read, source 2's narrowed read, and the held-away alts check's read to that same platform. The narrowed read never asks for balances or a household total to reconcile against.